Before letting a customer export a garden design, a landscaping app polls every helper agent one by one to learn whether any is still busy. That costs a request per helper on each refresh.

One field answers the question more simply. In a Claude Managed Agents (beta) multiagent session, the coordinator and its subagents each run in a thread, and the session status aggregates the thread statuses. If any thread is `running`, `session.status` is `running`, even when the coordinator's own thread has nothing to do. The app can check the session alone and hold the export while it reports `running`.

The reverse inference is not safe. A dynamic workflow run (a bulk job the agent starts) that is running also keeps the session `running` while none of its threads is working. To see which helper is busy, the app lists the threads and reads each `status`.